**Incident retrospective: a scope upgrade that left one customer unbilled**

*Background.* Our product uses Linked billing, a beta feature of Claude Platform OAuth. A customer approves our app, which connects their Claude organization to one of our user profiles, and our back end can then bill Claude API requests to them. After the approval, the back end trades a one-time code for a connection ID and OAuth tokens. That step is the code exchange.

*What we changed.* One customer's connection had only the `billing:attribution` scope, and we sent their admin to approve `billing:attribution offline_access`. Their profile was already connected, so this was a repeat approval, where the result of the exchange is decided by two things: the scopes on the existing connection and the scopes just approved.

*What we misunderstood.* We expected `offline_access` to be added to the connection we had. A change of scopes works by replacement: the exchange ends the earlier connection along with its OAuth tokens and creates another under a new ID. The app must then store that ID and the new tokens.

*What happened.* The exchange failed with a 5xx response. We read that as "nothing changed", but after a 5xx on a scope change the earlier connection might have ended already. Ours had. The requests we billed to this customer were refused, and they stay refused until a new exchange succeeds.

*Recovery.* The procedure has at most two steps:

1. Send the customer to approve once more, with the new scopes.
2. Only if that exchange returns `invalid_grant`, unlink the customer and have them link again.

Step 1 succeeded for us, so we saved the new connection ID and OAuth tokens, and billed requests went through again.

*Follow-up.* A 5xx on a scope-change exchange now alerts on-call and prompts the customer to approve again.